While listing the tools on his freshly started server, a front-end developer building a store portal notices that nothing there draws a chart or loads a skill, and he suspects a broken install. Nothing is broken. The merchant-mcp-server in Anthropic's anthropics/commerce-agents repository serves no presentation tools, because those are custom tools declared in the agent manifest and executed by the portal, which is his side of the system. For that reason the `stage_shows_preview` setting is off. The server also has no `load_skill` tool, since the Managed Agents platform loads skills itself. A third absence is `run_analysis`, which this server does not offer either.